**Q: I've been reading through the Zoom Virtual Agent sample code, and my understanding is that sending the `openURL` command as a JSON payload is still the recommended way to launch a link. Correct?**

No. According to the virtual-agent skill in the partner-built Zoom plugin for Claude (anthropics/knowledge-work-plugins), the `openURL` command JSON payload is marked deprecated in 2024 sample code comments. The skill's versioning and drift reference lists it under "Deprecated or Legacy Patterns" for Zoom Virtual Agent integrations.

The same reference names what it prefers for launching URLs: DOM anchor links with `target="_blank"`, `window.open()` in a JavaScript context, and native URL interception in WebView delegates. The deprecation it reports comes from those 2024 comments in the sample code.